On the second turn of a test, Mei's spreadsheet-auditing agent has read four big files and sits far above the 30,000-token threshold she configured. Nothing has been dropped from the conversation, and she suspects a bug.

It is working as designed. Mei is using tool-result clearing in the Claude API (beta `context-management-2025-06-27`), with these Python settings inside the edit:

```python
"type": "clear_tool_uses_20250919",
"trigger": {"type": "input_tokens", "value": 30_000},
"keep": {"type": "tool_uses", "value": 4},
```

The edit fires server-side only when two conditions both hold: the context is past the `trigger`, and more than `keep` tool uses are on record. With exactly four calls and `keep` at 4, nothing is old enough to remove. Once further calls accumulate, tool results older than the most recent four are replaced with placeholders and the context size drops.